When a developer asks Claude for a frontend design and wants to avoid a generic look, prompting is the lever that one Claude Cookbook recipe concentrates on. Its goal is frontend work with a distinctive, polished appearance. The guide dates from October 2025 and is listed under the name "Prompting for frontend aesthetics."